Adaptive thinking on Claude Platform lets Claude determine how much to reason on each request. Left alone, it produces as much thinking as the request and the model's default effort call for, effort being the setting that governs how often and how deeply Claude thinks. Keep this default until your own testing reveals too much or too little thinking. Four situations justify an adjustment:

- Long reasoning appears on requests that don't need it.
- A request that needed care gets a fast, shallow answer.
- Only some turns of a conversation are hard.
- The model answers without thinking unless asked.